The Claude API's beta Delete a Telemetry Destination endpoint can be called with curl at `api.anthropic.com`. The command sets the method with `-X DELETE`, sends `anthropic-version: 2026-10-21`, and authenticates with an API key as a bearer token. `$DESTINATION_ID` holds the destination's `tdst_...` ID, and the deletion can't be undone.

```bash
curl https://api.anthropic.com/v1/organizations/telemetry_destinations/$DESTINATION_ID \
    -X DELETE \
    -H 'anthropic-version: 2026-10-21' \
    -H "Authorization: Bearer $ANTHROPIC_API_KEY"
```